When tasks must run in a fixed order, Anthropic's pattern is the sequential workflow; when independent tasks can run across agents at the same time, it is the parallel workflow; and when an output needs iterative refinement, it is the evaluator-optimizer workflow. As a project's requirements change, these are often nested or combined, which is why Anthropic's article "Common workflow patterns for AI agents—and when to use them" treats them as building blocks, not rigid templates.